After fifteen years of modal editing, Ingrid finds stray `j` and `k` characters scattered through her Claude Code prompts, because her fingers try to move the cursor the way they do in her editor.

Claude Code's vim editor mode brings vim-style editing to the prompt input, with NORMAL, INSERT and VISUAL modes. She can enable it from inside a session by running `/config` and going to Editor mode. She can also set it in her user settings file, `~/.claude/settings.json`:

```json
{
  "editorMode": "vim"
}
```

Once it's on, `Esc` takes her to NORMAL mode, where `h`, `j`, `k` and `l` move the cursor left, down, up and right, and `i` returns her to inserting text before the cursor.